**`global.anthropic.claude-fable-5-2` on Amazon Bedrock**

`global.anthropic.claude-fable-5-2` is an example of an inference profile ID, the kind of identifier that calls Claude Fable 5.2 on Amazon Bedrock. Send it to `bedrock-runtime`, since no other Bedrock endpoint serves the model. Outside Amazon Bedrock, the plain model ID applies on every platform, and the Python update from Claude Fable 5.1 is a single line:

```python
model = "claude-fable-5-1"  # Before
model = "claude-fable-5-2"  # After
```